`/corporate-legal:customize`, a skill for editing the practice profile in Anthropic's corporate-legal plugin (repository anthropics/claude-for-legal), has a guardrail that reads "Never delete a section." When a user asks to "remove" something from the profile, the skill directs Claude to set it to `[Not configured]` and to explain what that state means for the plugin's behavior.